# Runbook: resuming a Claude Agent SDK conversation in a CI job

Use this when a conversation started elsewhere must continue in a pipeline or on a server. Two separate ownership rules apply.

## 1. Organization access

In the Claude Agent SDK and in Claude Code, a conversation that came from another organization can produce a 403 error, whichever model you call. Only a credential from the originating organization lets it continue.

1. Unset every key or token belonging to a different organization. A leftover one can override your other credentials.
2. In the CI job or server, apply the originating organization's Workload Identity Federation settings.
3. To resume on your own machine instead, sign in to that organization.
4. Where neither a sign-in nor federation settings exist for it, use one of its Developer API keys.
5. If that organization is out of reach, begin a new conversation.

## 2. Account-bound reasoning

Thinking blocks, which carry earlier reasoning, work only in the producing account or a linked one when they come from Claude Fable 5.2, Mythos 5.2, Opus 5.6, Sonnet 5.6, Sonnet 5.5, or Haiku 5.5. Elsewhere the API drops them unbilled, and the drop doesn't fail the request. The boundary depends on the platform:

- **Organization:** Claude API, Claude Platform on AWS, Claude Models on Google Cloud (Anthropic managed), Microsoft Foundry
- **AWS account:** Amazon Bedrock
- **Google Cloud project:** Claude Models on Google Cloud (Google managed)

## 3. If the job also changes models

Which switches keep the reasoning under preserved thinking is identical across platforms, so no per-cloud lookup is needed. When the history holds blocks from several models, compare each of them individually with the model the job will call.